**Signature verification and URL validation compared**

Two checks in the Zoom plugin's webhooks preflight runbook (partner-built, in Anthropic's knowledge-work-plugins repository) use the webhook secret. They sit next to each other in the runbook's sequence, which runs from endpoint reachability to signature verification, URL validation handling, event subscription setup and processing pattern, and closes with quick probes, a fast decision tree, and a retry and idempotency guardrail.

| | Signature verification | URL validation |
|---|---|---|
| Position in the runbook | Second check | Third check |
| What the receiver handles | The `x-zm-signature` header | A challenge with `event = endpoint.url_validation` |
| Input combined with the secret | The timestamp header and the raw request body | `payload.plainToken` |
| Use of the computed value | Checked against the header | Returned as `encryptedToken`, along with `plainToken` |

In signature verification, the receiver computes a value for its own check. It takes the `x-zm-request-timestamp` header and the raw request body and applies this formula:

```text
payload = "v0:" + x-zm-request-timestamp + ":" + raw_body
expected = "v0=" + HMAC_SHA256(webhook_secret, payload)
```

The two prefixes differ by one character: the payload begins with `v0:` and the expected signature begins with `v0=`. The timestamp header has a second job as well, because the runbook says to reject stale timestamps.

In URL validation, the receiver computes a value to send back. It hashes `payload.plainToken` with the webhook secret and, when required, answers with the expected `plainToken` and the computed `encryptedToken`. The runbook says to return both values exactly.